**Q: `automatic` vs. `always_awake` in Claude Tag: what's the actual difference?**

The difference is whether Claude may stop reading the channel. Both are types of the `reply_mode` setting, and under both Claude reads the Slack channel and replies when it can help.

With `automatic` (**Respond automatically** in claude.ai), Claude can stop reading a quiet channel or a busy one on its own. With `always_awake` (**Always awake**), it doesn't do that. For a channel that sits idle for days and then needs attention, `{"type": "always_awake"}` is the closer fit, although that mode might not be available in every channel. The Claude Tag API that sets these modes is in beta and open to Claude Enterprise organizations only.